**Valuation Analysis in an Initiating-Coverage Report**

Anthropic's GitHub repository anthropics/financial-services includes an equity-research vertical plugin with a skill called initiating-coverage. The skill's Task 5 reference, `task5-report-assembly.md`, describes how Claude should assemble the final initiation report, and it assigns pages 31-40 to Valuation Analysis. The Valuation Methodology section there is set at 800-1,200 words. Its parts are DCF Analysis (300-400 words), Comparable Companies (300-400 words), Precedent Transactions (200-300 words, only if applicable), Valuation Reconciliation (200-300 words), and Price Target & Recommendation (300-500 words).

The discounted cash flow (DCF) part explains the methodology and supports three key assumptions in different ways. WACC, the weighted average cost of capital, comes with a calculation breakdown. Terminal growth comes with a rationale, and terminal margin comes with a justification. A discussion of the sensitivity analysis follows, and the part ends with a DCF value per share.

Comparable companies analysis starts with the reason for picking these particular 5-10 peers. It presents a statistical summary of maximum, 75th percentile, median, 25th percentile and minimum. It then explains the multiple selected, choosing among EV/EBITDA, EV/Revenue and P/E, and justifies why the target deserves a premium or a discount. This part also closes with a value per share.

Precedent transactions appear only when applicable. That part addresses transaction relevance, analyzes the control premium and states its own per-share value.

Reconciliation brings the methods together. It gives the rationale for weighting them, and the reference offers DCF 50%, comps 40% and precedent 10% as an example. It shows the weighted average calculation, sets out a low/base/high valuation range and names the final price target.